# Design note: hosting, environments, and credentials in Claude Code cloud sessions

## Hosting

Claude Code cloud sessions execute on cloud infrastructure. The default host is infrastructure that Anthropic manages. The alternative is the organization's own self-hosted environment, which runs a session when that session is routed to it.

## Configuration

No cloud session runs without a cloud environment. The term refers to a saved configuration that determines what the network can reach, which environment variables are set, and which setup scripts run. For a user who doesn't have one yet, onboarding can set up a **Default** environment whose network access level is **Limited**.

## GitHub credentials

In Anthropic-hosted environments, the session's VM never holds the user's GitHub credentials. They remain encrypted on Anthropic's servers. GitHub operations that start in the VM go through the GitHub proxy, which attaches the credential server-side.

## Organization settings that restrict cloud sessions

| Organization setting | Effect |
| :- | :- |
| Zero Data Retention enabled | `/web-setup` and other cloud session features can't be used |
| Customer-managed encryption keys (CMEK) | Cloud sessions can't be started |
| HIPAA configuration applied | `/web-setup` can't be used; an Owner can turn on cloud sessions once the unified HIPAA configuration is applied |

`/web-setup` is the terminal command that connects GitHub by sending the local `gh` CLI token to the user's Claude account. Of the three settings, the HIPAA case is the one where an Owner can turn cloud sessions on, so members of such an organization should ask an Owner whether the unified configuration is applied and cloud sessions are on.